Each night, a restaurant review site condenses the day's diner comments into summaries that nobody reads until morning. The job sends about 20 million input tokens and gets back about 2 million output tokens, and the developer wants a smaller bill without changing models.

Claude Sonnet 5.6 has a base price of $2 per million input tokens and $10 per million output tokens. At those rates the nightly run costs $40 for input plus $20 for output, or $60.

The Batch API is the fit here. Batch API requests get a 50% discount, and the discount applies to both input and output. For Claude Sonnet 5.6 that works out to $1 per million input tokens and $5 per million output tokens. Submitted as batch requests, the same job costs $20 plus $10, a total of $30.